**Q: Where does a Docker Compose install of the Claude Enterprise MCP tunnel keep its server cert? And is checking the original box enough?**

The certificate is `data/tls.crt` in the install's deployment directory. From that directory, print its expiry date:

```bash
sudo openssl x509 -in data/tls.crt -noout -enddate
```

Checking one machine isn't enough when you have several. Only the first host renews, on the daily schedule from setup. Hosts that you added get a new certificate only when you copy it to them, so an added host can be close to expiry while the first host shows a healthy date. Run the command on every host, and copy each new certificate over after a renewal. With the option of your own server certificate, you renew it yourself instead.